An IT administrator at a logistics company keeps a spreadsheet of every add-on that staff connect to Claude, with a column for the exact names of the tools each one exposes. The sales team has asked for an add-on that handles contract signatures, and he needs to fill in its row.

The add-on is the Zoho Sign MCP connector, which its Claude marketplace listing describes as letting AI assistants manage electronic signatures and document signing workflows using natural language. The listing names four tools:

```
ZohoMCP_executeTool
ZohoMCP_getFeatures
ZohoMCP_getSchema
ZohoMCP_listTools
```

All four begin with the prefix `ZohoMCP_`, followed by `executeTool`, `getFeatures`, `getSchema` or `listTools`. He copies them with the capitalization shown and records the tool count for Zoho Sign as four.